Arjun, a data engineer, built a Claude Code skill that runs his pipeline's report script and feeds the result to Claude. Two things puzzle him. Warning messages from the script show up among the numbers, and on busy days Claude gets a file path with a few lines in place of the whole report.

Both follow from how Claude Code handles injected commands, the `` !`<command>` `` placeholders whose output is inserted into a skill before Claude reads it. With the default `bash` shell, stderr is merged into stdout, so anything the script writes to the error stream lands in the injected text. If Arjun doesn't want the warnings there, the command has to keep them off stderr.

The file path appears when output passes the Bash tool's inline ceiling. Such output isn't truncated: Claude receives a path to the file plus a short preview.